Measuring uptake of Cowork's features inside claude.ai chat means looking past the `chat` and `cowork` product values, which hold little of that activity. For daily, weekly, and monthly headcounts, activity summaries offer `chat_cowork_unified_daily_active_user_count`, `chat_cowork_unified_weekly_active_user_count`, and `chat_cowork_unified_monthly_active_user_count`. For user activity and for skill, connector, and plugin usage, read the `chat_cowork_unified_metrics` object. All of these track Chat and Cowork unified, which the Claude Enterprise Analytics API mostly reports under the product value `chat_cowork_unified`.